`omnicasa-basics` is a skill in the Omnicasa plugin for Claude that sets out house rules for working in Omnicasa, a real estate CRM, with the omnicasa tools. Its description says to use it whenever a task reads or changes Omnicasa properties, contacts, agenda, tasks, documents or messages. Both reading and changing those records fall within its scope.